A finance director is skeptical of a proposed AI purchase. If the tool only speeds up what her team already does, she doubts it is worth the trouble, and she admits the team is not always sure what to ask of its data.

Henry Lindemann, COO and co-founder of BlueFlame AI, spoke to both doubts in Anthropic's BlueFlame case study. Of the company's Claude-powered platform he said, "This isn't just about saving time—we're enabling analysis that was economically unfeasible before." On the second doubt, he said, "Our clients know what they want from their data, but they don't always know all the questions to ask," and added, "We help them discover both questions and answers." The case study describes this as surfacing insights that teams might have missed. These are BlueFlame's claims about its own platform for lean investment teams.